**How the Zoom Meetings API organizes its webinar paths**

The partner-built Zoom plugin for Claude, kept in Anthropic's knowledge-work-plugins GitHub repository, includes an endpoint inventory at `skills/rest-api/references/meetings.md`. It sorts the Zoom Meetings API into 19 tags, and Webinars is the largest, with 53 operations. Every path is relative to the base URL `https://api.zoom.us/v2`. The file tells developers to check the Zoom API Hub operation page for exact scopes before implementation.

The first segment of a path divides these operations into four families.

Paths that begin with `/users/{userId}` belong to a user. A webinar is created with `POST /users/{userId}/webinars` (operation ID `webinarCreate`), and a user's webinars are listed with GET on the same path (`webinars`). Templates follow the same pattern at `/users/{userId}/webinar_templates`, where GET is `listWebinarTemplates` and POST is `webinarTemplateCreate`.

Paths that begin with `/webinars/{webinarId}` address one webinar. At that exact path, GET reads it (`webinar`), PATCH updates it (`webinarUpdate`) and DELETE removes it (`webinarDelete`). A status change has its own call, `PUT /webinars/{webinarId}/status` (`webinarStatus`).

The `/live_webinars` prefix holds one operation, which deletes a chat message from a live webinar: `DELETE /live_webinars/{webinarId}/chat/messages/{messageId}` (`deleteWebinarChatMessageById`).

Under `/past_webinars/{webinarId}`, the Webinars tag lists five operations, all of them GET. They return absentees at `/absentees` (`webinarAbsentees`), past instances at `/instances` (`pastWebinars`), participants at `/participants` (`listWebinarParticipants`), poll results at `/polls` (`listPastWebinarPollResults`) and Q&As at `/qa` (`listPastWebinarQA`).